Giving an existing Claude Managed Agents (beta) session access to Linear's MCP server involves two matching pieces: a server entry with the URL, and a tools entry that refers to the server by name. Because both arrays replace the old ones, the Python code below assumes `current_tools` and `current_servers` hold the session's present entries. With the session idle, both go in the `agent` argument of `client.beta.sessions.update()`:

```python
client.beta.sessions.update(
    session.id,
    agent={
        "tools": current_tools + [{"type": "mcp_toolset", "mcp_server_name": "linear"}],
        "mcp_servers": current_servers + [
            {"type": "url", "name": "linear", "url": "https://mcp.linear.app/sse"}
        ],
    },
)
```